Four models fall within the scope of Anthropic's May 2026 advice on computer and browser use: Opus 4.6, Sonnet 4.6 and Haiku 4.5, grouped as the Claude 4.6 family, plus Claude Opus 4.7. The advice holds for all of them except where a difference is called out. It rests on Anthropic's internal experimentation, and Anthropic cautions that new models and techniques may lead to updates. These conditions are set out in "Best practices for computer and browser use with Claude," published May 13, 2026.